Anika edits notebooks for a team that contributes to Anthropic's claude-cookbooks repository. One draft ends by retelling its steps in order, in broad terms, and never returns to the goals it promised at the start. She needs clear grounds to send it back.

The cookbook-audit skill, the repository's rubric-based guide for notebook reviews, names three conclusion anti-patterns. One is the generic summary, such as "We've demonstrated how the SDK enables...". Another is simply restating what the notebook did without guidance. The third is not mapping back to the stated learning objectives, the bullets in the introduction that say what the reader will be able to do. The skill's preferred alternative is actionable guidance on applying the lessons to the user's specific context. Anika asks the author to revisit each objective and tell readers how to use the approach in their own work.